**Briefing: BrightHire in the Claude marketplace**

BrightHire is a listing in the Claude marketplace, found at claude.com/marketplace/plugins/brighthire. The page carries an "Add to Claude" link, which opens in a new tab, and sums up BrightHire's purpose in one line: "Search, summarize and analyze hiring data."

The listing's longer description says that BrightHire retrieves and analyzes hiring data, and it names five groups of material that this data includes:

1. Scheduled interview context and prep materials.
2. AI-generated notes and post-interview summaries.
3. Interviewer scorecards and candidate assessments from the user's ATS.
4. Structured interview guides with questions and competencies.
5. Job descriptions for open positions.

ATS stands for applicant tracking system. The listing attaches this origin to the third group, the scorecards and assessments, with the words "from your ATS (e.g., Greenhouse)". Greenhouse is offered there as an example of such a system, and it is the only ATS that the listing mentions by name.

These groups relate to different points around an interview. Prep materials and the context of a scheduled interview concern a conversation that is on the calendar, while post-interview summaries concern one that has finished. Job descriptions are tied to open positions, and the interview guides hold the questions and competencies. The description introduces all five groups with the word "including", and every capability above is stated as the listing's own claim.